**Memory tool versus clearing and compaction (Claude API)**

The Claude API memory tool carries information from one session to the next by saving it to files that persist. Two other context strategies in the API cannot do this. Tool-result clearing drops old, re-fetchable tool results from the conversation, and compaction distills the conversation into a summary. Both operate only on the current context, so neither has anything to offer when a new session begins and the window is empty. Use the memory tool when a later session needs what an earlier one learned.